`write:rbac_groups` is the scope an Enterprise Admin API key needs, on top of `write:members`, to give a Claude Enterprise member the `managed` role. A managed member draws permissions from the custom roles attached to their groups, which is why the group write scope is involved. With a key holding both scopes, the Python SDK call is:

```python
client = anthropic.Anthropic()

user = client.organization.users.update("user_01AbCdEfGhIjKlMnOpQrSt", role="managed")
```